A houseplant-care app lets the platform pick which model steps in when Claude declines a question. Now the developer wants those second tries kept at the normal pace, and can't find where to say so.

The app uses server-side fallback in the Claude API, which retries a refused request on another model, with `fallbacks: "default"`. In that form no entry can set `speed`. Each attempt follows the general rule: it is fast if the request sets `speed: "fast"` and you have fast mode on that model with room under its rate limit, and standard otherwise.

Controlling the speed requires naming the fallback models yourself in place of `"default"`, and giving each entry a `speed`. In Python, an entry for standard speed is:

```python
{"model": model, "speed": "standard"}
```